**Who does the arithmetic in a Claude tool call**

The value `82.41459599177428` in the Claude Cookbook recipe "Using a calculator tool with Claude" (published April 3, 2024) was computed by the developer's Python program and not by Claude. Claude supplied the expression `15910385 / 193053`, and these lines of the recipe's `calculate` function evaluated it and converted the result to a string:

```python
result = eval(expression)  # noqa: S307
return str(result)
```

Calling `eval()` this way is bad practice and is there purely as a demonstration. Production code should use something safer, for example a math parser or `ast.literal_eval`. The function that routes Claude's request to `calculate` is `process_tool_call`.